**Which kind of key do I need to read a Plugin's installation settings? I'm new to all these scopes.**

List Plugin Installation Settings (`GET /v1/organizations/plugins/{plugin_id}/installation_settings`) in the Claude API's Plugins API accepts these credentials:

- an Admin API key with the `read:plugins` scope
- an Admin API key with the `read:org_audit` scope
- a Compliance Access Key with the `read:compliance_org_data` scope

One condition applies to the last option: `read:compliance_org_data` is accepted only while the Compliance API is enabled. An Admin API key needs just one of its two scopes, not both. Whatever credential you pick, the Plugins API itself is open only to Claude Enterprise organizations, excluding those with HIPAA readiness enabled.